**Q: If the same RTMS started event reached my server twice, I assume the Zoom plugin's manual example wouldn't open a second connection. Have I got that right?**

You have. When a Zoom RTMS started webhook arrives, the manual WebSocket example in the Zoom plugin for Claude (anthropics/knowledge-work-plugins) passes `payload.object` to `handleRTMSStarted`, which reads `rtms_stream_id` and `server_urls`. Any stream ID already tracked in the `activeSessions` map is ignored. A new one is recorded, and the code then connects to the signaling WebSocket, the RTMS control plane, at `server_urls`.

```javascript
const { rtms_stream_id, server_urls } = payload;
const idValue = payload.meeting_uuid || payload.session_id;

if (activeSessions.has(rtms_stream_id)) {
  console.log('Already connected to this stream, ignoring');
  return;
}

activeSessions.set(rtms_stream_id, {
  idValue: idValue,
  startTime: Date.now()
});

connectToSignaling(idValue, rtms_stream_id, server_urls);
```